False answers or the execution of targeted payloads can result when an AI agent retrieves contaminated context to answer a query. The contamination sits in a vector database, where malicious data arrived by way of an over-trusted pipeline, a direct upload or a poisoned source. Anthropic's "Zero Trust for AI Agents" guide calls this attack on retrieval-augmented generation RAG poisoning, and treats it as a kind of memory and context poisoning.